A marketing agency's account manager was tired of reformatting AI-drafted weekly client summaries, which came back with different headings and layouts each time. She wanted every one to follow the agency's template. Anthropic listed consistent, brand-aligned formatting among the benefits of fine-tuning Claude 3 Haiku in Amazon Bedrock, announced July 10, 2024. Fine-tuning trains a custom version of the model on prompt-completion pairs, which are inputs matched with the ideal outputs. According to Anthropic, a fine-tuned Claude 3 Haiku can generate consistently structured outputs tailored to exact specifications, such as standardized reports or custom schemas. Anthropic adds that this supports compliance with regulatory requirements and internal protocols. For the agency, the practical step would be writing each completion in the template's exact layout, since those completions define the output wanted.